**A ten-minute tool job and a conversation the server no longer holds**

Picture an agent that starts an async tool call needing ten minutes, sends no other request in the meantime, and finally submits the result along with the previous response `id`. The Claude Messages API answers with a 404, so the application must resend the whole conversation. The cause is the short life of message threads (beta header `message-threads-2026-08-12`): server-side storage behind the `thread` field can lapse before a slow call finishes.